Some SMTP servers need no sign-in, and a self-hosted Claude Managed Agents server can use one with no credentials: remove the username and set no password. Removing just one of the two is a mistake, because a half-configured sign-in leaves the server unable to send email and, in some cases, unable to start. An SMTP server that does need a sign-in takes both values. The name goes in `mail.username` (environment variable `CMA_MAIL__USERNAME`, no default), and its password is `mail.password`.